**The `workspace_id` query parameter of List Tunnels**

`workspace_id` is an optional string query parameter of `GET /v1/organizations/tunnels`, the deprecated Anthropic Admin API endpoint that lists MCP tunnels. It accepts a Workspace ID that begins with `wrkspc_` and restricts the results to tunnels in that Workspace. When it is omitted, tunnels from all Workspaces are listed.

```bash
curl "https://api.anthropic.com/v1/organizations/tunnels?workspace_id=wrkspc_01AbCdEfGhJkLmNpQrStUvWx" \
    -H 'anthropic-version: 2026-10-21' \
    -H 'anthropic-beta: mcp-tunnels-2026-05-19' \
    -H "Authorization: Bearer $ANTHROPIC_API_KEY"
```

The endpoint will be removed after a migration window, and new integrations should use `/v1/tunnels` on the Claude API.